A bookkeeping app sends invoice text to Claude through a Google Cloud project, and the developer is drawing a diagram of where that text goes. Her first draft keeps every arrow inside the Google Cloud box, with Google labeled as the party handling the data.

For Claude Models on Google Cloud (Anthropic managed), the draft needs two corrections. This offering is the Claude API operated by Anthropic and reached through a Google Cloud project, and the data processor is Anthropic. Also, some supporting services work on data outside Google Cloud; Anthropic's trust and safety systems are one example.

For how long data is kept, she can use the Claude API's data retention policy. The Anthropic managed offering follows that same policy, model-specific requirements included, so she should look up the rules for each model the app calls.